**Picking the first token-saving feature for a Claude agent**

*Tool search, context editing, programmatic tool calling. Which first?*

It depends on where your agent's tokens are going. Begin with the feature that matches that spot, and add the others afterward if they fit too.

If tool definitions fill the requests because the agent has 10 or more tools and most aren't needed each time, start with tool search. When long tasks pile up tool results that Claude is finished with, context editing (in beta) is the match. For an agent that calls tools many times where a simple rule could pick which results to keep, use programmatic tool calling. As an example, a codebase assistant with 70 tools that uses 2 or 3 per question should add tool search first.